Model code that nests a `Config` class, decorates with `validator` or calls `dict()` does not match the style recommended for Python MCP (Model Context Protocol) servers. The deprecated `dict()` gives way to `model_dump()`, the deprecated `validator` to `field_validator`, and the nested `Config` class to `model_config`. Anthropic's mcp-builder skill lists these replacements in its Python guide under the heading "Pydantic v2 Key Features".